`ANTHROPIC_ENVIRONMENT_KEY` is the environment variable that supplies the environment key to a worker in a self-hosted Claude Managed Agents environment. The worker is the process on your infrastructure that polls Anthropic's work queue and executes tools. You generate the key in the Console, on the environment page, after creating the environment. Its value has the form `sk-ant-oat01-...`.